**Q: Claude says "Couldn't reach the MCP server" when I add my custom connector, but the endpoint is definitely up. So it's a network problem on Anthropic's side, right?**

Not necessarily. The message means that Claude couldn't complete the connection handshake, and that isn't always a network failure. If your MCP server requires authentication, Claude performs OAuth discovery before it can connect: it fetches the metadata that tells it where your authorization server is and how to get a client identity. A failure in that step can show up as "Couldn't reach the MCP server" on claude.ai or in the desktop app, even though the MCP endpoint itself is reachable. For an authenticated server, request the `/.well-known/` discovery documents with `curl` from a public network before you conclude that the network is at fault.